**Restricting a project list to a time range**

A caller of Anthropic's Compliance API who wants only projects created or changed within a certain period supplies RFC 3339 date-time bounds. A lower bound is exclusive with `gt` and inclusive with `gte`, while an upper bound is exclusive with `lt` and inclusive with `lte`. Bounds on creation time go in the `created_at` query object and bounds on update time go in `updated_at`, both optional on `GET /v1/compliance/apps/projects` (List projects).